Before sprint planning, a product manager at a bike-rental company has to settle where the new support feature will live. The team has argued about it for a week without a clear list of options.

The Contact Center Integration guide in the Zoom plugin, a partner-built Claude plugin in anthropics/knowledge-work-plugins, narrows the decision to three surfaces for a Zoom Contact Center integration. The first is a Contact Center app inside the Zoom client. The second is an embed on a website. The third is a native mobile app.

The choice matters because the guide attaches a different approach to each: engagement APIs and events for the Zoom client app, campaign/web SDK scripts for the website, and Android/iOS SDK service lifecycle patterns for mobile. Since riders mostly use the company's phone app, she picks native mobile.